A developer who needs the complete type definitions for actions in Anthropic's email-agent demo, or details of the WebSocket protocol and frontend integration, is sent beyond the action-creator skill to a separate document. The same holds for the ActionsManager implementation, advanced examples, and logging and the audit trail. Actions here are reusable email operations that a user runs by clicking a chat button in this local-development demo from anthropics/claude-agent-sdk-demos. The skill identifies the full specification as `ACTIONS_SPEC.md`, in the project root.